How do the two AWS-hosted targets of the beta Anthropic Terraform provider differ in their provider arguments? Each needs a region and an account, given as `aws_region` and `aws_account_id`. They use different `platform` values: `"aws"` for Claude Platform on AWS and `"bedrock"` for Claude Managed Agents on Amazon Bedrock. Beyond that, Claude Platform on AWS asks for one extra argument that names a workspace, and that argument is `workspace_id`.